**Is there a separate URL for chatting with a Managed Agents session and another for tool replies?**

No, one endpoint handles these inputs. In Claude Managed Agents (beta header `anthropic-beta: managed-agents-2026-04-01`), a session is a run of an agent, and your client sends it input with a `POST` to `https://api.anthropic.com/v1/sessions/$SESSION_ID/events`. The JSON body holds an `events` array, and each entry's `type` says what you are sending:

- `user.message` carries a message from the user.
- `user.custom_tool_result` returns the output of a custom tool that you ran.
- `user.tool_confirmation` allows or denies a paused tool call.

The URL and method stay identical across all three. Only the object inside `events` changes, so a single helper function can send any of them over raw HTTP.